The error `Unable to Move Resource State` means that a `moved` block tried to change a resource's type, and the plan stops there. In the Anthropic Terraform provider, `moved` blocks are for changing addresses only. If the goal was to turn an `anthropic_workspace` into an `anthropic_beta_workspace`, use the steps on the `anthropic_beta_workspace` reference page in the Terraform Registry instead: https://registry.terraform.io/providers/anthropics/anthropic/latest/docs/resources/beta_workspace